**Q: My habit with AI tools is to point at every relevant file myself, then copy the answer out of the chat into a document. Is that how I should work with Claude Cowork too?**

No, both steps can go. Once you have set a working location, by selecting **Work in a folder** in the chat bar, Claude Cowork finds what is relevant on its own. It then writes the result to that same location as a real file, which you can open, share, or keep editing. The working location can be a folder on your computer, in the Claude desktop app, or a Project.